**Q: I'm assuming that anything I build with the Exotool plugin can be deployed no matter which plan I'm on. Is that right?**

No. The Exotool listing in the Claude plugin marketplace attaches a condition to deployment: the complete code of an app can be deployed "on plans that include deployment." A plan without deployment does not meet that condition, so check what yours includes if you intend to deploy. The listing describes the earlier steps separately. You describe a Progressive Web App (PWA), Claude designs its screens, logic and stored data in your Exotool account, Exotool compiles the device-side and server-side code, and every save updates a live preview. Deployment of the complete code is the step that the listing ties to the plan.